Typing straight into a widget, scrolling a list inside it, and matching it to the wallpaper are options Anthropic listed specifically for Android phones in its December 14, 2026 announcement. They apply to the custom Home Screen widgets that users ask Claude to build, a beta feature of the Claude app that on Android requires version 12 or later.